**Q: I assumed the description on a Claude Agent SDK custom tool was just a comment for other developers, so I left mine nearly blank. Does Claude even look at it?**

It does. Claude reads the description to decide when to call the tool, so it should state what the tool does. The name has a different job: it is the unique identifier Claude uses to make the call. A weather tool shows the split. The name `get_temperature` identifies the tool, while the description `"Get the current temperature at a location"` tells Claude what it is for. Both are passed as the first two arguments to `@tool` in Python or `tool()` in TypeScript, ahead of the input schema and the handler.